**Your own method faster, or room for a better one**

A list of steps buys speed on the approach you already use, since Claude follows it and works as you would have. Describing the result you want and what counts as success leaves the method open, and Claude may pick one that had not occurred to you. Claude Academy's beta course AI Fluency for Scientists teaches this distinction in a 3-minute lesson called "Give Claude an outcome, not instructions."